**Can I just return `trustBootstrapDelivery` from my bootstrap server so nobody sees the approval dialog?**

That won't work. Claude Desktop never accepts `trustBootstrapDelivery` from the bootstrap response itself. The key tells the app whether to trust your bootstrap server (the endpoint that returns each user's configuration), so it has to come from device management or the local configuration file.

Set in one of those places, it overrides the default consent behavior in either direction. It can remove the prompt where `bootstrapUrl` came from a local file or user-scope registry policy, and it can require the prompt where machine-scoped device management set `bootstrapUrl`. If your configuration is a local file, put the key in that file, because delivering only this key through device management makes the app ignore the local file.